Claude Fable 5.1 gives no uniform answer to a request whose earlier turns were edited: a 400 might or might not come back, and the scope of enforcement is decided per model. Bedrock and Vertex have a firmer rule. Accounts and projects that first used Claude there on or after August 31, 2026 receive the 400. Those that started earlier might or might not.